`Anthropic::BaseTool` is the class that a tool subclasses for the beta tool runner in the Claude API's Ruby SDK, the helper that runs tools when Claude calls them. Inside the subclass, `doc` sets the tool description, `input_schema` points to the class declaring the expected parameters, and `call(input)` holds the implementation. The SDK converts the definition to JSON schema automatically.

```ruby
class GetWeatherInput < Anthropic::BaseModel
  required :location, String, doc: "The city and state, e.g. San Francisco, CA"
end

class GetWeather < Anthropic::BaseTool
  doc "Get the current weather in a given location"
  input_schema GetWeatherInput

  def call(input)
    JSON.generate({temperature: "20°C", condition: "Sunny"})
  end
end
```